**Some Admin API calls won't take my API key. What kind of credential am I supposed to use, and why are these calls special?**

In a Claude Console organization, the Admin API treats certain requests as *sensitive actions*. A request falls into that group when it can change who has access, weaken your organization's protections, or move its data. Inviting a member and replacing the IP allowlist are two examples.

Send these requests with an access token that has the `org:admin` scope. The reason is lifetime: such a token is short-lived, so a leaked one can do less harm. By default, no type of API key can perform sensitive actions, which explains why your key gets refused on these particular calls.